**I assumed Get Chat Project Usage lists every project we have. I queried one week and several `claude_proj_` projects are absent.**

It lists only projects with chat activity in the requested range, and leaves out those with none from `starting_date` to `ending_date`. In the Java and PHP SDKs these parameters are `startingDate` and `endingDate`; in C# and Go they are `StartingDate` and `EndingDate`. If you're naming IDs from a Usage and Cost Analytics API report (beta header `analytics-usage-cost-2026-08-24`), try a wider range: when a project had chat activity outside your week, the wider request can return its name. January 1, 2026 is the earliest date that the range can start.